Two friends compare notes: one is a platform engineer whose company reaches Claude through its cloud provider, and the other is a hobbyist on the Pro plan. Both want to try Anthropic's security tooling on their code and wonder whether their access qualifies. According to Anthropic's changelog entry of Nov 24, 2026, the Claude Security plugin for Claude Code runs on a paid plan, the Claude API, Amazon Bedrock, Google Cloud's Agent Platform, or Microsoft Foundry. The engineer qualifies if her provider is one of those three cloud platforms. The hobbyist has one extra step, because on Pro dynamic workflows must be turned on before using the plugin. He does that in Claude Code's settings command:

```
/config
```

One exception applies to him: the plugin's GitHub Action for beta pull request review can't sign in with a Claude subscription.